**Recording the starting point of a deployment in a slash command**

Later steps of a deployment workflow read a saved record of where it began. That record can be YAML in `.claude/deployment-state.local.md` holding `workflow`, `environment: $1` (the first argument), `stage: initialized` and three values filled by bash execution: `branch` from `` !`git branch --show-current` ``, `commit` from `` !`git rev-parse HEAD` `` and `timestamp` from `` !`date -u +%Y-%m-%dT%H:%M:%SZ` ``. Writing it is the job of the initialize command in the Claude Code deployment example of advanced-workflows.md, from the plugin-dev plugin's command-development skill, whose frontmatter reads:

```markdown
---
description: Initialize deployment
argument-hint: [environment]
allowed-tools: Write, Bash(git:*)
---
```